Receiving `grant_required` from a Claude Admin API Create Workspace request with a customer-owned Amazon S3 bucket (Enterprise Frontier Safeguards, beta) means no workspace was created. If Anthropic approved only specific workspaces, a new one falls outside that approval. Organizations with Legacy Zero Data Retention (ZDR) should contact their Anthropic account team. All others should:

1. Create the workspace without a bucket.
2. Ask the account team to have it approved.
3. Attach the bucket.